# Before and after: a tutoring app with lesson and quiz modes

A tutoring product on the Claude API, running Claude Opus 4.8, alternates between a lesson mode and a quiz mode within one conversation.

## Before

```python
system = f"You tutor algebra. User name: {name}. Mode: {mode}."
tools = QUIZ_TOOLS if mode == "quiz" else LESSON_TOOLS
```

This Python builder defeats prompt caching, which reuses a stored prompt prefix only while its bytes match. The Claude API renders tools at position 0, so exchanging one tool list for the other discards the whole cache at each mode switch. The name and mode in the system prompt are a second problem: they sit ahead of the full history, so a new value invalidates everything that follows.

## After

```python
system = [{"type": "text", "text": TUTOR_PROMPT, "cache_control": {"type": "ephemeral"}}]
tools = sorted(ALL_TOOLS, key=lambda t: t["name"])
messages.append({"role": "user", "content": student_text})
messages.append({"role": "system", "content": "Quiz mode is now active."})
```

One tool list, sorted by name so that it serializes the same way each time, serves both modes. The mode now travels as message content. Giving Claude a tool that records the mode transition would preserve the cache as well.

If the quiz begins at turn 5, the first four turns stay cached, because a message at turn 5 invalidates nothing before it. Claude Opus 4.8 supports the `role: "system"` message without a beta header, subject to platform availability. On Claude Sonnet 5, which lacks it, the mode and the student's name go into user message text.

The app also keeps Claude Opus 4.8 for both modes. Caches are model-scoped, so handing quizzes to another model mid-conversation would forfeit the cache.